A file reference of the form `sha256:<hash>:<path>` replaces a long text argument in a `tool_use` block's `input` when Claude sends text to a connector through a file, as some organizations allow. In Compliance API remote session transcripts (Claude Enterprise only), the result ends with one entry per reference: the line `[Text from file sha256:<hash>:<path>]`, then the text. An entry can be missing, for example after a denied call, a user stopping Claude during the call, an edit before sending, or a run on a self-hosted runner pool. File uploads and attachments use this kind of reference but get no entry.